An engineer designing a tool for long, structured creative documents is weighing how to organize the work: one pass over the whole text, or several steps. Jumpcut's design for ScriptSense, its Claude-powered product for screenplay analysis, is one example to look at. According to Anthropic's case study, the Jumpcut team built a multi-step, agentic architecture. It breaks a script down into its core components and works out the plot, character and thematic devices that form the story. The case study presents this design after noting that standard LLM summaries fall short of capturing the nuance and subtext of 100+ page screenplays, which often hold multiple storylines, flashbacks and shifting points of view.